From a shell, one curl command is enough to check whether an organization has the Compliance API turned on. It needs no identifier in the URL and authenticates with an `Authorization: Bearer` header holding `$ANTHROPIC_API_KEY`:

```bash
curl https://api.anthropic.com/v1/organizations/compliance_settings \
    -H 'anthropic-version: 2026-10-21' \
    -H "Authorization: Bearer $ANTHROPIC_API_KEY"
```

The operation that this command invokes is the Claude API's Get Compliance Settings, a GET request on `/v1/organizations/compliance_settings`.